When a browserless device app finds that its Zoom refresh token has expired, it has to begin authorization again by requesting a fresh device code:

```bash
POST https://zoom.us/oauth/devicecode?client_id={CLIENT_ID}

Headers:
Authorization: Basic {Base64(ClientID:ClientSecret)}
```

Until that happens, the app renews access with the `refresh_token` grant, exactly as an app using User Authorization would. This is how the zoom-oauth skill in the partner-built Zoom plugin for Claude (repository anthropics/knowledge-work-plugins) describes refresh in Zoom's Device Authorization flow.